**I wrote a generic Go helper that accepts `*pagination.Page[T]`, thinking every list call in Anthropic's SDK returns that. It works for beta models but not for agents. What's going on?**

List methods in anthropic-sdk-go don't all share one pagination type. The beta methods `client.Beta.Models.List` and `client.Beta.Messages.Batches.List` return `*pagination.Page[...]`. The beta method `client.Beta.Agents.List` returns `*pagination.PageCursor[...]`, and so do the organization list methods for telemetry destinations, their workspaces and Academy enrollments: `client.Organization.TelemetryDestinations.List`, `client.Organization.TelemetryDestinations.Workspaces.List` and `client.Organization.Academy.Enrollments.List`.

```go
// *pagination.Page[anthropic.BetaModelInfo]
models, err := client.Beta.Models.List(ctx, modelParams)

// *pagination.PageCursor[anthropic.BetaManagedAgentsAgent]
agents, err := client.Beta.Agents.List(ctx, agentParams)
```

Your helper matches the first group only, so the agents result needs code written for `*pagination.PageCursor[T]`.